The tax-season-organizer skill in Anthropic's Small Business plugin has a rule for seasonal businesses. Straight-line annualizing, which projects year-to-date (YTD) profit across twelve months, assumes the rest of the year looks like the part already earned, and the skill calls that "simply wrong" for a seasonal business. Claude is told to ask once whether the year runs evenly. If it does not, Claude uses the owner's own sense of the full year and labels it "owner estimate, not projected from YTD."